**I disabled an agent's Keycloak user two minutes ago, and our self-hosted Claude Managed Agents agent is still calling the MCP server's tools. Did I do it wrong?**

Possibly not. Disabling the user is the right way to stop an agent through Keycloak, but a token that was already issued can work for 5 more minutes. The exception is an MCP server that introspects the token each time.

Check as well that you disabled each user that the deployment's operator names, since every agent and subagent has its own Keycloak user. For an MCP server that introspects tokens, the realm needs a second client with **Client authentication** on and **Standard Token Exchange** off.